Before leaving the office, a data engineer named Hana usually props her laptop open so that a long refactoring job can finish. She would prefer to close the lid and check the result on the train.

A Claude Code cloud session lets her do that. It runs on a cloud VM, keeps running after she disconnects, and persists across devices, so a task submitted at claude.ai/code on the laptop is ready to review on her phone later.

The other ways to run Claude Code behave differently. A local session on her machine does not keep running when she disconnects. A local session with Remote Control, which adds chatting from claude.ai or the mobile app, continues only while the session stays open on her machine. Cloud sessions need Pro, Max, Ultra, Team, or an Enterprise seat that includes Claude Code.